**Q: We run a Node service, and Claude Code sessions in our self-hosted environment call it with a bearer token. How do I check that token with jose?**

In Claude Code self-hosted environments (public beta, Team and Enterprise plans), the `CLAUDE_CODE_SESSION_ACCESS_TOKEN` value is a JWT with an `sk-ant-cc-` prefix. Reject values without the prefix and slice it off. Then call `jwtVerify` with your `ccpool_...` environment ID as the audience, and check the role yourself:

```typescript
import { createRemoteJWKSet, jwtVerify } from "jose";

const JWKS = createRemoteJWKSet(
  new URL("https://api.anthropic.com/v1/code/.well-known/jwks.json")
);
const PREFIX = "sk-ant-cc-";
const EXPECTED_POOL_ID = "ccpool_...";

export async function verifySessionToken(raw: string) {
  if (!raw.startsWith(PREFIX)) {
    throw new Error("not a self-hosted runner session token");
  }
  const jwt = raw.slice(PREFIX.length);

  const { payload } = await jwtVerify(jwt, JWKS, {
    issuer: "ccr",
    audience: EXPECTED_POOL_ID,
    algorithms: ["ES256", "ES384", "ES512"],
  });

  if (payload["ccr:role"] !== "session_worker") {
    throw new Error("token is not a session_worker token");
  }
  return payload;
}
```

By default, a session behind a self-hosted Agent Proxy gets a token that works only through the proxy, so your service can't verify it. Register the runner directly to verify session tokens.